`file.content` holds either the uploaded file or the reason it isn't sent, and `file.sensitivity_labels` holds what Anthropic found when it looked for labels. Both are always present in an Inference hooks file frame (Claude Enterprise only; file checks are in beta), the upload request sent to the AI security server. With **Send file content** off, the `file` object can include:

```json
{
  "sensitivity_labels": {
    "type": "found",
    "labels": [
      {
        "type": "mip",
        "label_id": "33333333-3333-3333-3333-333333333333",
        "entra_tenant_id": "44444444-4444-4444-4444-444444444444"
      }
    ]
  },
  "content": {
    "type": "not_sent",
    "reason": "not_enabled"
  }
}
```